The range 0.0 to 1.0 is what the Claude API enforces for `temperature` under API version `2023-06-01`, where a value outside it produces a 400 `invalid_request_error`. Staying in range is not always enough. The parameter is removed on Opus 4.7, Opus 4.8, Fable 5/5.1/5.2, Claude Opus 5, Claude Opus 5.5, Claude Opus 5.6 and Claude Sonnet 5.6, though Claude Sonnet 5.6 can accept a default value before `2026-10-21`. The range rule belongs to `2023-06-01` only, since `2026-10-21` refuses the parameter for all models.